`owner_user_id` and `user` both describe an Artifact's owner in the Claude Compliance API's `GET /v1/compliance/apps/code/artifacts` results. `owner_user_id` is null for Artifacts published by an agent session; when set, it survives after the owner's account is deleted or the owner leaves every organization under the parent. `user`, an object with `id` and `email_address`, is null if an agent session published the Artifact, the owner's account was deleted, or the owner is no longer a member of an organization the key may read.